`busy` and `attention` are states of the desk pet in Anthropic's claude-desktop-buddy repository, an example ESP32 device that the Claude desktop apps can connect to Claude Cowork and Claude Code over BLE. The `busy` state is triggered when sessions are actively running, and it shows the pet sweating and working. The `attention` state is triggered when an approval is pending: the pet looks alert and the device's LED blinks.